**Prompt chaining with Claude**

Prompt chaining means breaking a complex task into smaller subtasks that Claude handles individually. The technique improves accuracy and reduces errors and inconsistencies, because each subtask receives Claude's full attention, which is not the case when Claude has to handle everything at once. Two reference answers in the evaluation of the Claude Cookbook guide on Retrieval Augmented Generation (published July 2, 2024) gave this reasoning, without tying it to a particular Claude model version.